`userIdentity.accountId` and `userIdentity.principalId` are the AWS CloudTrail fields that identify Anthropic as a caller of your customer-managed key in Enterprise Frontier Safeguards (beta, Claude Platform). The first shows `915198916910`, and the second ends in `:anthropic-cmek`. Whichever service holds the key, every call from outside your team should come from the identity named on the setup page for that service. Report any other caller to your Anthropic account team.